# Briefing: roles, models and accounting in the migration stress test

**Subject:** `prompts/03-stress-test.md`, from Anthropic's Claude Code Migration Kit, which tests a migration rulebook on a few files ahead of the translation fan-out.

**Inputs.** The user supplies `[3]` for the number of files, plus `[target language]`, `[target formatter]`, `[implementer model]` and `[reviewer model]`. The Model plan approved at the feasibility gate provides the last two.

**Model assignment.** Every subagent call must name its model. Falling back on the session default is logged as a deviation.

| Role | Model |
|---|---|
| Translators, pilot implementer | `[implementer model]` |
| Reviewers, diff inspector | `[reviewer model]` |
| Fixers | `[implementer model]`, unless the Model plan says otherwise |

**Rule-following roles.** Translator A, one of two translators kept in separate contexts and workspaces, uses a throwaway worktree on a branch that never merges. It obeys the rulebook literally, cites a rule for each nontrivial choice, and marks silences inline without making up policy. The pilot run sends the same files through the real pipeline with its real prompts: one implementer, two adversarial reviewers, one fixer. Reviewers cite the rulebook section for any deviation by the implementer. Good output reached by ignoring the rules fails the pilot, because "the fan-out depends on obedience, not on three files going well".

**Accounting.** The pilot's per-file timings and the manifest size yield the report's closing estimate of fan-out duration, in both wall-clock and active-attention minutes. A timestamped line also goes into `migration/cost-log.tsv` under the columns `step`, `timestamp`, `wall_clock_min`, `tokens`, `subagents` and `model`. The prompt's sample of a valid row is:

```
3	2026-06-11T14:02Z	21	2035336	35	claude-sonnet-4-6
```

Fields are separated by tabs, `key=` prefixes are not allowed, and a value that isn't available is written as `unknown`.